Translation quality, contextual understanding, tone consistency, and handling of glossary rules and HTML structure were the four measures in a side-by-side test of several providers' language models. The test material was real merchant content in multiple language pairs, and Anthropic's case study reports that Claude came first on every measure. The company behind this structured benchmark was Reversia, which was choosing an LLM (large language model) for a rebuilt translation layer. By the time of the case study, its main translation model was Claude Sonnet 4.6.